**My understanding is that Lawtern's case-law research in Claude covers the European courts as well as Polish ones. Have I got that right?**

Yes. The orzecznictwo skill in the Lawtern plugin for Claude researches Polish case law and also the case law of the Court of Justice of the EU (abbreviated TSUE in Polish) and the European Court of Human Rights (ETPCz). Its listed uses are gathering material for a pleading, describing the state of the case law, collecting arguments for and against a thesis, summarizing a judgment, and checking case reference numbers ("sygnatury"). The skill's name is the Polish word for case law. As with the rest of Lawtern, the listing describes the answers as informational and says they are not legal advice.